To type the input argument of `navigate`, `screenshot`, or `left_click` in a TypeScript driver for Claude's beta browser toolset, import `BetaBrowserNavigateInput`, `BetaBrowserScreenshotInput`, and `BetaBrowserLeftClickInput` from `@anthropic-ai/sdk/resources/beta`. A second path covers return values, contexts, constructor options, and the error used for refusing URLs. `BetaBrowserNavigateResult`, `BetaScreenshotResult`, `BetaToolsetCallContext`, `BetaURLContext`, `BetaBrowserToolsetOptions`, and `ToolError` all come from `@anthropic-ai/sdk/helpers/beta/toolsets`.

```typescript
import type { BetaBrowserNavigateInput } from "@anthropic-ai/sdk/resources/beta";
import {
  type BetaBrowserNavigateResult,
  ToolError
} from "@anthropic-ai/sdk/helpers/beta/toolsets";
```